**`budget=None` in the Python SDK**

`budget=None` is the Python spelling of `"budget": null`, the session update that deletes the spend cap from a Claude Managed Agents (beta) session. Work paused by the budget resumes, and the `session.updated` event that follows has `budget` set to `null`. The step cannot be undone, because a session that has lost its budget can never receive another. To retain a cap, change the budget to a new value instead.

```python
unbudgeted_session = client.beta.sessions.update(session.id, budget=None)
print(unbudgeted_session.budget)  # None
```